Ingrid, a data analyst, built a Claude Code mod with two commands. `/rowcount` should report a number that she and Claude both work from. `/dashboard` only opens a pane, yet her placeholder word "opened" lands in the transcript each time.

What appears depends on the value returned by the `command.run` hook, the function that handles a mod's command. A returned `text` prints in the transcript after the plugin's name, and Claude reads it unless the mod hides it from Claude. Returning `{}` prints nothing, which suits a command that only opens a pane.

```javascript
on('command.run', { command: 'rowcount' }, async ($, e) => {
  return { text: 'orders table: 48210 rows' }
})

on('command.run', { command: 'dashboard' }, async ($, e) => {
  // Open the pane here
  return {}
})
```

Hiding printed text requires v2.1.326 or later, a return of `{ text, isTextDisplayOnly: true }` without calling `next`, and a registration without `immediate`.